Escalation-flagger, part of the commercial-legal plugin in Anthropic's anthropics/claude-for-legal repository, judges a contract term against whichever playbook section fits the company's side of the deal: `### Sales-side playbook` or `### Purchasing-side playbook`. That section shows whether the term is inside the fallbacks or triggers an automatic escalation. The skill's reasoning is that "a term that's fine on one side can be a hard-no on the other." Claude also records the side in the drafted ask, so the approver knows which playbook was applied.